**Q: A colleague told me that any NIH-funded trial can replace the informed consent write-up with a short policy statement. Is that what the NIH/FDA template in Anthropic's clinical-trial-protocol skill allows?**

Your colleague has stretched the rule too far. The NIH/FDA clinical protocol template in the clinical-trial-protocol skill of the anthropics/healthcare repository limits that allowance to NIH Intramural Research Program studies only. For those studies, a statement referencing compliance with NIH Human Research Protections Program policies and procedures is adequate for Subsection 10.1.1, Informed Consent Process. NIH funding alone does not qualify a trial, so a study outside the Intramural Research Program is expected to describe its procedures for obtaining and documenting consent under the 10.1.1 subheadings.